# Briefing: image inputs and attached resources on a deployment

**Subject.** The `anthropic_beta_deployment` data source of the Anthropic Terraform provider (`anthropics/anthropic`, public beta) describes a Claude Managed Agents deployment, a configured instance of an agent. Two of its read-only attributes show what sessions created from that deployment receive: `initial_events` and `resources`.

**Attached resources.** The `resources` list holds what is attached to those sessions, in three variants: `file`, `github_repository` and `memory_store`. It echoes the input minus write-only credentials, so those credentials do not come back when the data source is read.

**Images in the opening message.** The `initial_events` list holds events sent to each session immediately after creation. A user message among them can include an image, whose origin is recorded under `initial_events.user_message.content.image.source` in one of three forms. A `url` form gives the URL of the image to fetch in its `url` attribute. A `file` form gives `file_id`, the ID of a previously uploaded file. A `base64` form gives `data` and `media_type`.

**Inline images.** Within the `base64` form, both attributes are read-only Strings. The base64-encoded image data is in `data`. The MIME type is in `media_type`, with example values of "image/png", "image/jpeg", "image/gif" and "image/webp".

**A name used in both places.** The variant name `file` occurs under `resources` and under the image `source` attribute, and each has a `file_id` for a previously uploaded file. The resource variant also has `mount_path`, which defaults to `/mnt/session/uploads/<file_id>`. The image variant has `file_id` only.